**Python pattern for running a turn of computer use calls?**

How do I structure the code so one failed action halts the others? This is for `computer_toolset_20260801` on the Claude API.

**Answer:** Keep a `failed` flag across the loop. Once it is set, answer the remaining blocks with the not-executed text. Until then, call your handler inside `try`:

```python
NOT_EXECUTED = "Not executed: an earlier computer action in this turn failed."

def process_tool_calls(response):
    tool_results = []
    failed = False
    for block in response.content:
        if block.type != "tool_use" or block.toolset_name != "computer":
            continue
        result = {
            "type": "tool_result",
            "tool_use_id": block.id,
            "toolset_name": "computer",
        }
        if failed:
            result["content"] = NOT_EXECUTED
            result["is_error"] = True
        else:
            try:
                result["content"] = handle_computer_action(block.name, block.input)
            except Exception as err:
                result["content"] = f"Error: {err}"
                result["is_error"] = True
                failed = True
        tool_results.append(result)
    return tool_results
```

`handle_computer_action` is your own function that performs the named action. Every computer call receives a result, whether it succeeded, failed or was skipped.